**Esc on a background MCP task's question**

Pressing Esc on a question from a background MCP task in Claude Code means "answer later". Claude Code 2.1.325 (November 13, 2026) gave the key this meaning. Nothing goes to the MCP server when you press it, and the question remains in `/tasks`, where you can find it again.